`ZOOM_MEETING_NUMBER` is the environment variable that holds the meeting identifier for a macOS app using the Zoom Meeting SDK. The macOS Meeting SDK reference in the Zoom plugin, part of Anthropic's knowledge-work-plugins repository, lists its requirement as "Join/start", meaning it is needed to join a meeting or to start one. The value can come from the Zoom invite, from the web portal or from the Meetings API.